How does a team know its credentials swap worked? A ferry operator's engineer has connected a timetable-question bot on k3s to Anthropic and is looking at the response from the token exchange, unsure what a good one contains.

In Workload Identity Federation (WIF), the pod's projected Kubernetes service account token is traded for an Anthropic access token. Two fields confirm success:

- `access_token`, whose value begins with `sk-ant-oat01-`
- `expires_in`, a value measured in seconds

Seeing both verifies the setup. The engineer should read `expires_in` as seconds, not minutes or milliseconds.

A failed exchange looks different: an opaque `401` with `authentication_error` and the message `Authentication failed`. In that case the deny reason is on the Claude Console's authentication history page, `https://platform.claude.com/keys/workload-identity?tab=history`.